**Beyond matching numbers, can Claude point out methodological problems in a paper's stats?**

Yes, and you can ask for it directly. When you give Claude a manuscript and its raw data in Claude.ai and ask it to verify the statistics, add an instruction to flag any problems it notices. Useful examples to name are wrong tests for the data type, sample sizes that don't add up, and p-values that seem mathematically questionable. One way to phrase it:

```
Flag any problems you notice - things like using wrong tests for the
data type, sample sizes that don't add up, or p-values that seem
mathematically questionable.
```

Place this alongside your request for Claude to rerun each analysis and compare its results with what the paper reports.